**Q: I assumed a network quality level of 0 in the Zoom Video SDK for Web is the worst possible connection. Is that how the scale works?**

Not quite. On the 0–5 scale of the `network-quality-change` event, 0 means unknown, 1 is bad and 5 is excellent. Alongside `level`, the payload carries `userId` and `type`, which is 'uplink' or 'downlink'. The example in the Zoom plugin for Claude shows a network warning when `level <= 2`, a condition that also matches the unknown level 0:

```javascript
client.on('network-quality-change', (payload) => {
  const { userId, type, level } = payload;
  // type: 'uplink' | 'downlink'
  // level: 0-5 (0=unknown, 1=bad, 5=excellent)

  if (level <= 2) {
    showNetworkWarning(userId, type);
  }
});
```